A drone-survey planner lets surveyors change course mid-task. When one types "forget that field, map the north one," the backend sends the cancel signal and the new instruction together. It gets a 400 while the agent's session awaits an answer to a call.

The planner uses Claude Managed Agents (beta, header `managed-agents-2026-04-01`) with async tools. While such a session is at the status `requires_action`, the API rejects a `user.message` event if the same request also has a `user.interrupt` event, the event that interrupts the agent.

The interrupt must go in a request of its own, so the backend needs two requests: one holding only `user.interrupt`, and another holding the `user.message`. At an interrupt the server can close a call and give it an error result, so the backend should stop that call's work itself if the work must not continue.